An annual report runs long, and its designer only needs to inspect the tables on pages 2 through 5. Rendering everything would be wasted effort. The docx skill in the resume-generator demo (anthropics/claude-agent-sdk-demos) uses `pdftoppm`, from Poppler, to turn PDF pages into images, and it gives a command for exactly this range:

```bash
pdftoppm -jpeg -r 150 -f 2 -l 5 document.pdf page  # Converts only pages 2-5
```

Each option has one job:

- `-r 150` sets the resolution to 150 DPI, adjustable to balance quality and size.
- `-jpeg` outputs JPEG, and `-png` outputs PNG if that is preferred.
- `-f N` sets the first page to convert, so `-f 2` starts from page 2.
- `-l N` sets the last page to convert, so `-l 5` stops at page 5.
- The final argument, `page`, is the prefix for output files.